One archive action leaves a Claude Managed Agents scheduled deployment (beta header `managed-agents-2026-04-01`) recoverable, and another ends it permanently. The permanent case is archiving the agent that the deployment runs: the deployment becomes archived as part of that operation, with no entry added to its run history. The recoverable case is archiving one of that agent's subagents. There the problem surfaces at the next cron trigger, which pauses the deployment and writes a failed run whose error type is `agent_archived_error`.